**Decision Guide: Should This Component Update Automatically?**

Anthropic's guide "Zero Trust for AI agents" gives a rule for updates at the infrastructure layer of an agentic deployment. The questions below apply it to one component at a time.

**1. Is the risk of an automated update causing an outage acceptable for this component?**
If it is, the guide recommends enabling automatic updates. Its reasoning is that manual approval steps add delay, and that delay is now the primary risk. The recommendation is conditional, and it covers only components that pass this test.

**2. Is the update signed and from a trusted supplier?**
If so, it should flow through automatically.

**3. Is the change unsigned?**
It should be rejected outright. The guide asks readers to treat "auto-update on" and "verify signatures before deployment" as complementary, not contradictory.

**4. What happens if an agent is compromised or fails anyway?**
Time matters here as well. The guide states that speed determines damage once compromise occurs, and that recovery capabilities restore known-good states rapidly, which minimizes the period during which compromised agents operate and limits blast radius. Its Enterprise tier, the level it says most organizations should aim for, specifies automated rollback with health checks. Under that capability an automated deployment verifies agent health, reverts by itself when health checks fail, and keeps a deployment history that makes reversion fast. The guide says this arrangement removes human reaction time, so failing or compromised agents are caught before an operator has noticed a problem.